# What an Administrator Inherits After Leaving Claude Enterprise

Claude Desktop on 3P is the Claude desktop app configured to send all model inference through a third-party provider: Amazon Bedrock, Google Cloud's Agent Platform (formerly Vertex AI), Microsoft Foundry, or the organization's own LLM gateway. An organization that moves there from Claude Enterprise gives its admins four new responsibilities: the cloud account, device configuration, cost controls, and monitoring.

Settings are managed through the web-based Enterprise Admin Console, an MDM profile, or a bootstrap server. That choice also decides how identity works. Console admins add users and groups, connect SSO and SCIM, and set permission policies for each group. Under MDM or a bootstrap server, access is handled through those tools together with the cloud provider's identity tools.

Some Claude Enterprise configuration stays behind. Model settings and custom roles remain in the Claude Enterprise organization, so model access has to be defined again. The `inferenceModels` setting supplies the model picker, and a console policy can narrow that list group by group. Server-managed settings for the Claude Code CLI do not apply on a cloud provider, which means CLI policy must reach machines as a file, a macOS profile, or Windows registry entries.

The app layout deserves attention too. Unified Claude merges Chat and Cowork into a single experience, and current Claude Desktop versions have it on by default, even where an admin turned Cowork off earlier. Switching Unified Claude off removes both Chat and Cowork and leaves Code untouched. If earlier settings leave only Code on, the newest versions preserve that state until December 17, 2026. Screenshots and training material should follow the Unified Claude layout.